Thousands of Claude API requests can pass through Anthropic's automated safety systems and classifiers in a day without adding a single access record to an organization's Compliance API Activity Feed. That outcome is expected, because automated processing is part of normal operation and is not logged as access. A record appears only when a human reviewer at Anthropic subsequently views the covered content. The activity written at that point is the `anthropic_access` event of Access Transparency, Anthropic's audit record of human access by its personnel.